# How to Lay Out Includes in a Zoom Windows SDK Project

Header order decides whether a Zoom Windows Meeting SDK project compiles. The Zoom plugin for Claude, found in Anthropic's knowledge-work-plugins repository, supplies include templates in its build-errors guide.

**The main file.** Start with `<windows.h>`, follow it with `<cstdint>` and the other standard headers, add the SDK headers in a fixed order, then third-party libraries, and finish with the app's own headers:

```cpp
// main.cpp
#include <windows.h>
#include <cstdint>
#include <iostream>
#include <fstream>
#include <string>
#include <thread>
#include <chrono>

#include <zoom_sdk.h>
#include <auth_service_interface.h>
#include <meeting_service_interface.h>
#include <meeting_service_components/meeting_recording_interface.h>
#include <meeting_service_components/meeting_audio_interface.h>  // BEFORE participants!
#include <meeting_service_components/meeting_participants_ctrl_interface.h>
#include <rawdata/zoom_rawdata_api.h>
#include <rawdata/rawdata_renderer_interface.h>

#include <json/json.h>

#include "AuthServiceEventListener.h"
#include "MeetingServiceEventListener.h"
#include "ZoomSDKRendererDelegate.h"
```

**The class headers.** An auth event listener inherits from `IAuthServiceEvent`, and its header pulls in `<windows.h>`, `<cstdint>` and `<auth_service_interface.h>`. A renderer delegate inherits from `IZoomSDKRendererDelegate` and needs `<windows.h>`, `<cstdint>`, `<rawdata/rawdata_renderer_interface.h>` and `<zoom_sdk_raw_data_def.h>`. Each template also declares `using namespace ZOOM_SDK_NAMESPACE;`.

**Recognizing an include mistake.** Two compiler messages point back to these lists, according to the guide. "identifier 'X' is undefined" means that the header defining `X` is missing, or that an SDK header was included ahead of `<cstdint>`. "unknown override specifier" means that a type used in a method signature is undefined, which usually traces to the same two problems: a missing include or the wrong order. When either message appears, compare the file against the matching template line by line.